In a data analysis chat tool, most turns are light, such as renaming a column, but now and then a user asks for a hard statistical argument. The developer wants Claude to work harder on only those turns of a long conversation that uses prompt caching. The Claude Messages API has two ways to run later turns at another effort level, the setting for how many tokens Claude spends. The first is per-message effort, a `system` message inside `messages` that sets the new level; it preserves the prompt cache and needs a model that supports it. The second is sending a different top-level `output_config.effort` on the next request, which can invalidate the cache in whole or in part. Since this tool depends on caching, the per-message route fits wherever its model allows it.